**A colleague warned me that automated provisioning could quietly turn our compliance settings off. Should I be worried about that?**

No. Automated provisioning never disables an organization's Compliance Settings, so it won't switch the Compliance API off behind your back. To turn it off through the Claude API, you call `POST /v1/organizations/compliance_settings` with `state` set to `disabled`:

```json
{
  "state": {
    "type": "disabled"
  }
}
```

Even that explicit request can be refused. If your organization has a feature that requires the Compliance API, the call can fail with HTTP 400 and the error code `compliance_api_in_use`.